The workspace admin at a university fundraising office got a request from the director: let staff keep building dashboards, but for now stop shared dashboards from showing results drawn from another person's connections. The admin, Oyelaran, needed to know whether that meant shutting off the whole data feature.

It doesn't, because Claude provides two separate controls. Admins can turn Claude Data on or off at any time in Organization settings > Artifacts. In the same place, they can turn live sharing on or off separately. Live sharing is the Claude Data feature that lets people in an organization who open a shared dashboard see results from the sharer's connections, even without access to the data source. Oyelaran can open Organization settings > Artifacts, leave Claude Data on, and turn live sharing off. If the director changes course, the same page lets Oyelaran turn it back on.